Trying to `echo` the agent's reply as one string got a board-game café's developer nowhere. The PHP page is meant to show the house-rules summary that an agent writes for each new game on the shelf.

In Claude Managed Agents, the agent's words arrive on the session's event stream as `agent.message` events. The PHP SDK exposes the body as `$event->content`, which is a list of content blocks, each with its own `type`. Code walks the list and reads `$block->text` only from blocks whose type is `text`:

```php
foreach ($stream as $event) {
    if ($event->type === 'agent.message') {
        array_walk(
            $event->content,
            static fn($block) => $block->type === 'text' ? print($block->text) : null,
        );
    }
}
```

Any block of another type falls through to `null` and prints nothing. Here `$stream` is the result of `$client->beta->sessions->events->streamStream()`, opened with a streaming Guzzle transporter before the user message is sent.